**If I deny a custom tool call in a Claude Managed Agents session, can I count on the Go session tool runner never executing it?**

That depends on your SDK version. The session tool runner, created with `client.Beta.Sessions.Events.NewToolRunner`, is meant to run allowed custom tool calls and send their results, but an older runner can run a call that was denied. Use the latest Anthropic Go SDK whenever you rely on it. The module is installed with:

```bash
go get github.com/anthropics/anthropic-sdk-go/v2
```

The denial itself comes from your code in any version. The runner sends no confirmations, so the event loop running beside it answers each call paused on `ask` with an allow or a deny result.